The match fields of a Claude Tag domain entry define which requests the host rule covers, and they matter most when you allow a host that's already reachable. If the channel's environment (Claude's sandbox) allows the host today, adding an allow entry can take access away, for example by refusing `POST` requests or breaking client certificates. Any method or port that should continue working has to be listed in those fields. Domain entries are managed through the Claude Tag API, a beta open only to Claude Enterprise organizations.